Client-side pruning, collapsing bulky tool results to one-line extracts at natural boundaries such as the end of a work phase, works on Claude models that do not run the preserved-thinking check (the check under which rewriting earlier turns invalidates later thinking blocks). In a Claude API agent loop on such a model, keep the message array byte-identical between prunes. Each prune then costs one cold prompt-cache miss instead of a new miss on every turn.